**We leaned on the built-in tracing dashboard with the OpenAI Agents SDK. Do we have to set up observability before our Claude Agent SDK port will work, and what does it use?**

Nothing has to be set up first. Telemetry is optional in the Claude Agent SDK, and your agent runs identically whether it is on or off, so the port can go ahead without it.

When you do want visibility, the SDK supports OpenTelemetry (OTel) natively. The reason is that it shares its runtime with Claude Code, and that runtime exports OTel metrics and events once telemetry is enabled. You turn it on with environment variables, including `CLAUDE_CODE_ENABLE_TELEMETRY=1`, and send the data to the observability stack your team already runs.